**A successful delete response with the secret still stored**

A success response doesn't prove that a secret is gone on a self-hosted Claude Managed Agents server backed by a secret manager. Removal inside the secret manager may have failed while the request reported success. The server's log records the failed removal along with the credential's ID, and you remove the leftover secret by hand. This applies to archiving or deleting vaults and credentials; the hosted service, by contrast, purges secrets on archive.